# Code review: predicting GenAI message parts for Claude spans

A test helper in Python predicts which message part an OpenTelemetry span from the Claude API or the Anthropic SDK records for a content block or a Claude Managed Agents event.

```python
PART_FOR = {
    "text": "text",
    "tool_use": "tool_call",
    "tool_result": "tool_call_response",
    "agent.tool_use": "tool_call",
    "agent.tool_result": "tool_call_response",
}

def expected_part(kind):
    return PART_FOR.get(kind, kind)
```

**The one-to-one lookup is right.** Each content block becomes one part, on the Messages API and in Managed Agents message events such as `agent.message`, and `text` maps to `text`. The message attributes are JSON strings in the OpenTelemetry GenAI conventions' message format, so the test has to parse them before comparing.

**Block types are missing.** `server_tool_use` and `mcp_tool_use` also map to `tool_call`. Add `mcp_tool_result` and server tool result blocks such as `web_search_tool_result` under `tool_call_response`, and map `thinking` to `reasoning` for Messages API spans.

**Events are missing.** `agent.custom_tool_use` and `agent.mcp_tool_use` produce `tool_call`. `user.tool_result`, `user.custom_tool_result` and `agent.mcp_tool_result` produce `tool_call_response`.

**Extra fields go unchecked.** Parts from `mcp_tool_use` blocks and `agent.mcp_tool_use` events carry `anthropic_mcp_server_name`. A `tool_use` block with a `toolset_name`, for instance `computer`, adds `anthropic_toolset_name`.

**The fallback is wrong.** For `image`, the helper returns `image`, but the span records `anthropic_image`. A block without a mapping gets its `type` prefixed with `anthropic_`, and the part has no other fields. For content blocks, the default should be:

```python
return PART_FOR.get(kind, f"anthropic_{kind}")
```